**What triggers `claude_plugin_archive_accessed`?**

That Activity Feed event marks a download of a plugin's files from a member's personal marketplace, made through the Admin API's Plugins API. It is the only Plugins API read call that the feed can record. Listing or retrieving plugins, versions and marketplaces produces no activity, and neither does listing a plugin's installation settings or shares. If your tool walks through the plugins with a Compliance Access Key (scope `read:compliance_org_data`, Compliance API on), those listing calls won't appear in the feed, while pulling a version's files out of a member's personal marketplace can show up under this event name.